A warehouse-operations agent on Claude Sonnet 5.5 sends this setting:

```json
{"thinking": {"type": "between_tools"}}
```

After a refusal, the developer's own code retries on Claude Sonnet 5 with a credit token, which redeems fallback credit. He needs to decide what happens to the setting.

Claude Sonnet 5.5 is the only model that accepts `between_tools`, so the retry can't carry it. He may omit `thinking` entirely or choose a type that the fallback model accepts.

The token narrows that choice. It survives only when `thinking` is left out, and only if the refused request sent the `server-side-fallback-2026-07-01` beta. Switching to another thinking type loses the token. To keep the credit usable, he sends that beta on the original Claude Sonnet 5.5 request and removes `thinking` from the retry.